**What is Anthropic's post on "AI-accelerated offense," and where does its advice come from?**

"Preparing your security program for AI-accelerated offense" is a post in which Anthropic published an initial set of defensive security recommendations and practical tips. The advice rests on what Anthropic's own security teams and researchers observed and learned while using frontier AI models to secure real codebases and systems. Anthropic presented the list as a starting point and not a finished standard. It said it would update the guidance as it and its partners in Project Glasswing, Anthropic's effort to apply Claude Mythos Preview to defensive security, continued their cybersecurity work.